An administrator needs to hand the company's start-up script a profile name with a space in it. Out of shell habit she wraps the name in single quotes, and the script receives two broken pieces.

Claude Code reads `CLAUDE_CODE_PROCESS_WRAPPER` (v2.1.208 or later) and the `processWrapper` setting (v2.1.210 or later) in one shared format. Usually the value is just the launcher's absolute path, such as `/opt/corp/launcher`, and the launcher's own arguments may follow it. The value is parsed as an argument list: whitespace splits tokens, and double quotes keep a token with spaces together. A single quote has no special meaning, so `'a b'` becomes two tokens. Her value should use double quotes:

```text
/opt/corp/launcher --profile "a b"
```

On Windows the variable is ignored and processes start unwrapped.